**Starting work once the pieces exist**

A travel-booking company has already provisioned an agent that fixes localization files, along with a cloud environment for it. The developer now needs the call that fires when a translator submits a job, plus something to record in the job table.

In Managed Agents on Claude Platform, that call creates a session, which ties an existing agent to an environment. The Python SDK exposes it in the beta namespace:

```python
session = client.beta.sessions.create(
    agent={"type": "agent", "id": agent.id, "version": agent.version},
    environment_id=environment.id,
    async_tools={"type": "enabled"},
)
print(session.id, session.status)
```

`agent` identifies the agent by ID and version, `environment_id` takes the environment's ID, and `async_tools` is set to `{"type": "enabled"}`. The returned object exposes `session.id` and `session.status`, and the developer can write both into the job row.